**Defining an outcome while calls are pending**

*My session has async tools and is sitting at `requires_action`. I sent one request holding a `user.message` and a `user.define_outcome`, and got a 400. What order does it want?*

Answer the pending calls first, and define the outcome afterward. In a Claude Managed Agents (beta) session with async tools, the API rejects a `user.message` event with a 400 when the session is at `requires_action` and the same request also carries a `user.define_outcome` event.

`user.interrupt` triggers the same rejection under the same condition, with a different fix: an interrupt goes in a request of its own, separate from the message.